**If I pick "Approve automatically" in the Claude Console, do new people get into everything right away?**

They get in right away, but their role sets what they can reach. "Approve automatically" is one of two approval modes for organization discovery, the feature that lets people find and join a Console organization when they sign up with a business email address. In this mode, people are added to the organization immediately when they ask to join, and they can immediately access the workspaces and resources their role permits.

An Admin chooses the mode under New member approval on the Security page. The alternative is "Require admin approval." Discovery isn't available to organizations with single sign-on (SSO) enabled.